Archive Federation Rule, a beta Claude API endpoint at `POST /v1/organizations/federation_rules/{federation_rule_id}/archive`, ends token exchange through the archived rule immediately. A federation rule binds an external OIDC identity to Anthropic and mints OAuth access tokens for its target, so archiving cuts off new tokens from that rule. It does not invalidate earlier ones: tokens minted before the archive remain valid until they expire.